The channel's sandbox is the isolated workspace where Claude runs when you use Claude Tag, the Claude app in a Slack channel. Whenever Claude opens a URL, the request comes from this sandbox, which reaches only the websites that your organization's setup allows. The web search setting has no effect on which sites those are. Web search follows a separate path on Anthropic's servers.